The head of product at a travel-booking startup is drafting her annual review of threats. A rival has launched a cheaper service, a hotel partner is unhappy, and a former contractor's login still works. She is unsure how to group these. The risk-assessment skill in Anthropic's Operations plugin lists examples for its six risk categories, and three of them apply here.

Strategic risks include market changes, competitive threats and technology shifts, which is where the rival's launch goes. Reputational risks include customer impact, public perception and partner relationships, so the strained hotel partnership is Reputational. Security risks include data breaches, access control failures and third-party vulnerabilities, and the lingering login is an access control failure. The skill's other three categories are Operational, Financial and Compliance.